A developer on a bike-rental chatbot wants every log line tied to the exact API call that produced it, so that an odd answer can be traced later. A colleague's logging helper looks for a `request-id` header. The chatbot, though, is trialling Claude through the OpenAI Python SDK, and the developer has started generating identifiers by hand because the helper records nothing.

The identifier is already in the response under a different header. With the Claude API's OpenAI SDK compatibility layer, which lets an official OpenAI SDK call Claude models, the `x-request-id` header is fully supported. It carries the Claude API request ID in place of the `request-id` header.

The fix is to have the helper read `x-request-id` for calls made through this layer and store that value with the log entry. Code written for OpenAI that already reads `x-request-id` needs no change of header name.